Choosing which service account a federation rule mints tokens for is done with that account's tagged ID, for example `svac_01SDCCSbTxrXDpWc1phhtcfK`. In the Anthropic Terraform provider, the ID is given as the optional String `service_account_id`, which sits within `service_account`, the one required nested attribute of the `target` block on the `anthropic_federation_rule` resource.

```terraform
target = {
  service_account = {
    service_account_id = "svac_01SDCCSbTxrXDpWc1phhtcfK"
  }
}
```